**Q: My support agent drafts replies from our help center and from order data that my app looks up for it. Do both need to be on the network allowlist? I'm using Python.**

Only the help center does. In Claude Managed Agents (beta), a lookup that your own application runs needs no entry in `allowed_hosts`, the list of hosts that a `limited` environment permits. The help center needs one because the agent reads it with the `web_fetch` tool. This Python SDK call creates a cloud environment with that single host:

```python
environment = client.beta.environments.create(
    name="support-agent",
    config={
        "type": "cloud",
        "networking": {
            "type": "limited",
            "allowed_hosts": ["help.example.com"],
        },
    },
)
```

Swap `help.example.com` for your help center's host. Keep the `networking` block in place, since a create request without it might get `unrestricted` networking.